Finding out why a user could not join an embedded Zoom meeting means catching the error from the join call and reading two properties. The description is in `error.message`, while the error code, suited to branching in a `switch`, is in `error.reason`. Both become available by wrapping `await client.join()` in try/catch, the approach used in Zoom Meeting SDK Web Component View.

```javascript
try {
  await client.join({
    // ... options
  });
} catch (error) {
  switch (error.reason) {
    case 'WRONG_MEETING_PASSWORD':
      console.error('Incorrect password');
      break;
    default:
      console.error('Join failed:', error.message);
  }
}
```